**Guidance lines for a marketplace blocked at load time**

`This marketplace source is explicitly blocked by your administrator` is the guidance line Claude Code shows in the `/plugin` **Errors** tab when the `blockedMarketplaces` blocklist names an already-registered plugin marketplace. The allowlist variant is different. When the `strictKnownMarketplaces` managed setting doesn't include the marketplace, the guidance line shows the allowed sources, or reads `Contact your administrator to configure allowed marketplace sources`.